# Two Views of One Lifecycle: Steps and Calls in Zoom's Electron Meeting SDK

The "Lifecycle Workflow" page in the Meeting SDK skill of the partner-built Zoom plugin for Claude, found in the anthropics/knowledge-work-plugins GitHub repository, presents its recommended runtime order for Electron integrations twice. One view is a seven-step list. The other is a sequence diagram with eight entries. The table lines them up.

| Seven-step list | Sequence diagram |
|---|---|
| 1. Initialize the SDK wrapper | `initSDK` |
| 2. Authenticate with an SDK JWT | `authWithJwt` |
| 3. Configure meeting parameters and settings controllers | no matching entry |
| no separate step | create/get meeting service |
| 4. Join or start the meeting | `joinMeeting`/`startMeeting` |
| 5. Bind meeting controllers and events | subscribe callbacks, then apply controller actions |
| 6. Optional raw data and advanced modules | no matching entry |
| 7. Leave the meeting and release SDK resources cleanly | `leaveMeeting`, then cleanup |

The two views agree on order but differ in detail. The diagram gives the creation or retrieval of the meeting service its own entry between `authWithJwt` and the join, and it shows leaving and cleanup as two entries where the list has a single seventh step.

The list, for its part, includes two steps that the diagram does not show: configuration and the optional raw data and advanced modules. A developer who follows only the diagram would not see step 3, whose position reflects the plugin's advice that settings should be applied before joining the meeting where possible.